**Where the 7x token figure in Claude Code comes from**

Roughly seven times the tokens of a standard Claude Code session is the cost to expect when work is spread over teammates running in plan mode. The multiplier arises because every teammate is a separate Claude instance maintaining a separate context window. This setup is the agent teams feature, and the way to restrain per-teammate usage is to keep team tasks small and self-contained.